**`claude_file_id` path parameter**

`claude_file_id` is the only path parameter of the Claude Compliance API endpoint `GET /v1/compliance/apps/chats/files/{claude_file_id}/content`, which downloads the binary content of a file referenced in chat messages. It is a string that holds the file's ID in tagged form, such as `claude_file_abc123`. With that example value, the request path becomes:

```
/v1/compliance/apps/chats/files/claude_file_abc123/content
```

The same parameter also accepts the id of a `project_file` returned by a project's attachments endpoint.